# How to read thread status in a session with async tools

In Claude Managed Agents (beta, header `managed-agents-2026-04-01`), async tools let the agent start scripts that make tool calls. The feature introduces no new status, stop reason or event type. What shifts is the moment at which a thread's status changes, so review the timing assumptions in your handler.

1. **Don't treat `running` as "nothing needs me."** A thread stays `running` while the agent responds, a script computes or the server runs a call, even if another call waits on you. The session goes idle only when none of its threads is `running`.

2. **On `requires_action`, read the list.** A thread goes idle this way when a call waits on you and nothing else can continue without an answer. The `stop_reason.event_ids` array names all calls waiting on you at that moment.

3. **Expect early resumes.** Answering the last waiting call moves the thread to `running`, but other input can do so sooner:
   - one answer, with other calls still waiting;
   - an accepted message;
   - an update that removes a waiting call's tool;
   - a message from inside the session.

   The last case needs nothing from you. Messages come either from you or from within, and the inside ones are a subagent's reply, a follow-up from the primary thread, and the notice that a workflow run ended.

4. **Allow for silent cycles.** After resuming, the thread can return to idle without any response from the agent.

5. **Interpret `end_turn` with care.** It has two causes: the agent waits with no script open and nothing left to read, or you interrupted the agent.